"Democratized access to complex development capabilities" is one of the benefits listed in Anthropic's article "What are the key benefits of transitioning to agentic coding for software development?" Agentic coding there means AI agents, such as Claude Code, executing entire development tasks autonomously. Under this heading, Anthropic claims that sophisticated development becomes accessible regardless of a developer's specialization, and that tasks requiring deep expertise become achievable when the developer works with Claude as a thinking partner.